**Help desk case file: two connector tickets in a Claude Enterprise organization**

Both tickets concern connectors, which let Claude retrieve data from and act in outside services.

**Ticket 1: "The Owner set Linear's write tools to Always allow, but mine are still on Always ask."**
An Admin tested from their own account and didn't see the problem. That test proved little, because role limits apply only to members whose role is set to "Custom," and an Owner or Admin may not see what those members see. The reporter had a custom role with the permission at "Always ask." On Enterprise plans, Claude compares the role's connector permission with the organization-wide action restriction and applies the stricter one, so "Always allow" could not raise this member above the role. The behavior was as designed.

**Ticket 2: "Signing in to the connector fails."**
The technician worked through the authentication steps in order:
1. Closed other Claude tabs, opened a private window, disconnected the connector and connected it again.
2. When it still failed, removed Claude's access in the service's own settings and connected again.
3. Checked with the service's admin, who may need to turn on access.

The error persisted, so the technician wrote to Support with the connector name, the time and timezone, and the newest `ofid_` reference from the error.

A note was added for future tickets. If a connector is connected and only one of its tools fails, there is no reference ID to look for. Support then needs the connector, the name of the tool and the time it failed.